Five certificate authorities (CAs) appear under **Certificates** for a water utility's MCP tunnel in Claude Enterprise, and the fingerprints printed from its installs explain only four. No one on the field-service tooling team recognizes the fifth. An Owner offers to revoke it and move on.

The right path has two stages. First, work with the Owner through the procedure to revoke an unused certificate. It begins by ruling out an innocent explanation: an old CA that one of the installs still serves.

If the CA remains unexplained after that check, treat the tunnel as compromised and also follow the response for a compromised MCP tunnel. This holds even when the Owner has already revoked the CA. A setup token's holder can add a CA until the token is revoked or expires, and revoking the token doesn't remove a CA that it added.